Claude Tag, which puts Claude in Slack for Team and Enterprise organizations, carries out its tasks in an ephemeral sandbox and not on the user's computer. The sandbox is a temporary environment tied to a conversation. It is created when the conversation starts, it holds any code or files that Claude is working with, and it is discarded when the conversation goes idle.